When logging Claude API traffic to debug lost thinking, record the summarizing call along with ordinary turns. Its presence shows whether the summary was made under the conversation's `system` and `tools`, whether the first request carrying the `compaction` block differs from it in those two fields, and whether the messages dropped are the ones it contained. These three checks on on-demand compaction (beta `compact-2026-09-04`) are added by `prefix_diff.py` when that request is in the capture.